Before a school's timetable agent overwrites anything, the vice principal wants to click "approve", though she has no interest in confirming simple reads. The old build handled this with the Claude Agent SDK's `permission_mode` and `can_use_tool` (`permissionMode` and `canUseTool` in TypeScript).

Claude Managed Agents (beta) replaces both with a setting on each tool, `permission_policy`. Java and PHP spell it `permissionPolicy`, while C# and Go use `PermissionPolicy`. Its values are `always_allow`, `always_ask` and `auto`. The developer can give reading tools `always_allow` and put `always_ask` on the tools that change files, so that every such call is reviewed. When a call pauses for approval, the client must send a `user.tool_confirmation` event.

Choosing `auto` lets the server evaluate each call. A call that the server evaluates as safe runs without reaching the client, so the vice principal would not see it first.